# Glossary: five terms for a hand-written Claude API agent in Python

The entries below use the Anthropic Python SDK and follow Anthropic's tool-using agent tutorial, which calls `claude-opus-5-6` and gives it calendar tools.

**`tool_use` block.** An item in `response.content` through which Claude asks your code to run a tool. Three attributes matter. `.name` says which tool to run, `.input` holds the arguments (passed to a handler as `tool_input`, they are read like `tool_input["title"]`), and `.id` identifies this particular call.

**`tool_result` block.** Your reply to one `tool_use` block. Its `tool_use_id` field carries the `.id` of the block that asked for it. When one response contains several `tool_use` blocks, build a list named `tool_results` with one `tool_result` per call and return them all in a single message, `{"role": "user", "content": tool_results}`.

**Agentic loop.** A program that departs from single-turn tool use in two respects. It repeats the cycle of running tools and returning results inside a `while` loop, and it keeps `messages` as one growing list where the single-turn program writes the array out again for each request.

**Running history.** The `messages` list in such a loop. Because each pass appends to it, every new Messages API request carries everything so far: what the user first asked, what Claude replied, and what the tools returned.

**Exit condition.** The loop continues while `stop_reason` equals `"tool_use"` and ends once Claude no longer asks for a tool. The last response then supplies the answer for the user:

```python
while response.stop_reason == "tool_use":
    ...  # run tools, append to messages, request again

final_text = next(block for block in response.content if block.type == "text")
print(final_text.text)
```